**`/reload-plugins [--force]` in Claude Code**

`/reload-plugins` reloads every active plugin so that pending changes apply without restarting Claude Code. Its output gives counts for each reloaded component and flags load errors. There is one case where it holds back: if the reload would change which MCP tools are loaded and invalidate the prompt cache, it warns you and skips the reload. To go ahead anyway, add the flag:

```
/reload-plugins --force
```